**What automatic Resumable Messages returns and costs**

Automatic resuming of Resumable Messages (beta, Claude API) changes what an application sees but not what it is billed for. The Anthropic SDK gathers the output of every request in the turn and returns it as one response. Its stream skips any repetition of output from before a pause, so that output appears once. Behind that single response are separate API requests, and the API bills each of them.